While browsing claude.com/marketplace over lunch, Oleksandr, a mobile developer, found a plugin he wanted for Claude Code. He began retyping its name into his notes and trying to recall the install syntax from memory.

The page does that for him. A plugin's **Claude Code** button on claude.com/marketplace copies the install command, in this form:

```bash
claude plugin install <name>@claude-plugins-official
```

This is the shell form of the command, so he pastes it into his shell rather than into the prompt of a running Claude Code session, where the equivalent starts with `/plugin install`. The `@claude-plugins-official` part names Anthropic's official marketplace, which Claude Code adds automatically the first time he starts an interactive terminal session. Running `claude plugin list` afterward shows the plugin with its version, scope, and status.